**`retrieve` on `client.organization.plugins`**

`retrieve` is the Python SDK method that fetches one plugin through the Plugins API for Claude Enterprise organizations. Create the client, pass the plugin's ID as the argument, and read fields from the returned object as attributes. The Enterprise Admin API key in use needs the `read:plugins` scope.

```python
import anthropic

client = anthropic.Anthropic()

plugin = client.organization.plugins.retrieve("plugin_01Hq3vX8kZcN2mB7pR4tY9wL")

print(f"id: {plugin.id}")
print(f"name: {plugin.name}")
```